**Q: Writing the error branch for bad answers from Claude. What should it do when `stop_reason` is `refusal` compared with something like `end_turn`?**

Branch on the Messages API response's `stop_reason` once the reply fails your check:

- **`refusal`:** Claude declined to respond. You can retry the request on another model. The response also includes a `stop_details` object that identifies the policy category behind the refusal.
- **`max_tokens`:** there might be no `text` block, so raise `max_tokens` and send the request again.
- **Anything else, `end_turn` included:** resend the request or report the failure.

Keep the `refusal` branch separate from the general one, since it's the case where switching models is the retry path.